House hunters wait several seconds at a blank chat window on a property listing site before the whole answer appears. The developer disabled incremental output on purpose, assuming that references to the listing documents were only available in a finished reply.

That trade-off is unnecessary, since Claude API citations work with streaming on the Messages API. There is no separate event type to subscribe to. Citations travel inside `content_block_delta` events, the same events that carry pieces of text, and the `type` inside `delta` tells them apart: `text_delta` for text, `citations_delta` for a citation.

```sse
event: content_block_delta
data: {"type": "content_block_delta", "index": 0,
       "delta": {"type": "citations_delta",
                 "citation": {
                     "type": "char_location",
                     "cited_text": "...",
                     "document_index": 0,
                     ...
                 }}}
```

The site can stream again, keep `"citations": {"enabled": true}` on its listing documents, and add a branch to its handler for `citations_delta`.